An engineer maintains a code review bot on Claude Opus 5.6 that posts a summary of Claude's reasoning beside each review. The request already sets `display` to `"summarized"` in the `thinking` parameter, yet now and then a thinking block, the content block that holds the reasoning, arrives with no text. The engineer suspects a bug.

This behavior is possible on both Claude Opus 5.6 and Claude Sonnet 5.6. Even with `"summarized"`, these models can return an empty thinking block, and that can happen in a response that ends normally.

The response's `stop_reason` tells the cases apart. It shows whether a refusal cut the reasoning off, or whether the output limit did, in which case the value is `max_tokens`. When the response ended normally, the bot can post the review and leave the reasoning summary out for that one.